What service, where, and when are the questions that most often settle how a vague inquiry should be sorted. Claude is instructed to pick just one question, the one whose answer would change the result, and to send that instead of a form or a list. This handling applies to inquiries with too little information to classify, which fall into the bucket called Unclear in Anthropic's Small Business plugin, within its speed-to-lead skill.